Someone who wants to ask Claude about a site's organic search results and website traffic can find a plugin for that purpose in the Claude marketplace. The reporting happens inside Claude, while Windsor.ai supplies the route to the underlying data. The plugin is called Windsor.ai for Organic Traffic, and the button labeled "Add to Claude" on its marketplace listing is how it gets installed.